# One user, one session, and still a thinking block error

A single user who never left their session can still have a request rejected by the Claude API over a thinking block. On models with preserved thinking, `claude-mythos-5-2` among them, each block is tested against the content in front of it, a test called the prefix check. Who the user is and which session the request belongs to play no part. When that earlier content differs, the 400 error describes the block as "bound to a different conversation", so look for altered content ahead of the block.